**The `~/.claude/` snapshot on a self-hosted runner**

The host's `~/.claude/` directory is the seed for session configuration in Claude Code self-hosted environments, which are in public beta on Team and Enterprise plans. The runner, the process that executes sessions on your infrastructure, captures a snapshot of it once at startup and gives each session its own config directory seeded from that snapshot. The `settings.json`, `CLAUDE.md`, hooks, agents, commands and skills in the runner image become the user-level baseline. A config change on a running host takes effect only after you restart the runner.